`target_type` is an optional, nullable string on the `role_assignment_granted` and `role_assignment_revoked` activities in the Claude Compliance API feed (`GET /v1/compliance/activities`). It states what kind of grantee received or held the role. Example values are "organization_member", "group", "organization", "account" and "email". The value "account" means an account outside the organization, while "email" means an invitee identified by email address.